**There are four of us. My understanding is that we could use all of Ambiguous without paying. Correct?**

Yes, going by the Ambiguous listing in the Claude marketplace. It says that teams of up to five can use all 17 apps for free, and a team of four falls inside that limit. The offer as stated covers the whole set of productivity apps in the Ambiguous workspace, which includes Docs, Mail, Chat, Sheets, CRM and Calendar, and not a reduced selection of them. The condition to keep in mind is team size: the free use is stated for teams of five or fewer.